No request body is needed to start a deployment immediately on `api.anthropic.com`. The deployment's identifier goes in the URL, `Content-Length: 0` declares an empty payload, and the key stored in `$ANTHROPIC_API_KEY` is passed as a bearer token alongside the version and beta headers:

```bash
curl https://api.anthropic.com/v1/deployments/$DEPLOYMENT_ID/run \
    -X POST \
    -H 'Content-Length: 0' \
    -H 'anthropic-version: 2026-10-21' \
    -H 'anthropic-beta: managed-agents-2026-04-01' \
    -H "Authorization: Bearer $ANTHROPIC_API_KEY"
```

This command calls the Claude API's beta endpoint known as Run Deployment Now.